Every night a cron job wipes `/tmp/work` on the single machine where a wedding-planning app's seating-chart agent runs its scripts, because files from different couples' jobs pile up in one folder. The developer wants each job to have a separate place to run.

Self-hosted Claude Managed Agents on Kubernetes is built that way. Each session gets its own sandbox pod, and inside that pod a worker runs the agent's shell and file tools. A component called the dispatcher polls the server for work and gives each session its pod, so the developer writes no assignment logic.

Both the dispatcher and the sandbox pods come from the `cma-sandboxes` Helm chart, one of two charts in the release archive, and they run in the namespace `cma`. Access to self-hosted Claude Managed Agents is requested through your Anthropic account team.